Every request from a board-game rules assistant sends the same long rulebook to the Claude API. The team added caching for it, but nobody can say how much of the input now comes from the cache or how near the busiest hour gets to the ceiling.

The **Usage** page of the Claude Console answers both questions. Its **Rate Limit - Input Tokens** chart plots three things: the hourly maximum uncached input tokens per minute, the current input tokens per minute rate limit, and the cache rate, meaning the percentage of input tokens read from the cache.

A second chart, **Rate Limit - Output Tokens**, plots the hourly maximum output tokens per minute alongside the current output tokens per minute rate limit. Comparing each hourly maximum with its limit shows the team whether the rulebook input or the generated answers sit closer to the cap.